Timing logs from an aquarium care app show an uneven pattern. All requests open with the same long fish compatibility guide and carry `cache_control`, yet some are processed faster and cost less than others.

This is how prompt caching works on the Claude API. For each request with caching enabled, the system checks whether the prompt prefix, up to the cache breakpoint (the point where the cached portion ends), is already cached from a recent query. If it is, the request is a cache hit: the cached version is used, which reduces processing time and cost. If it isn't, the request is a miss: the full prompt is processed, and the prefix is cached once the response starts.

The slower log entries fit misses, such as a request arriving after the default 5-minute lifetime has passed with no use. The faster ones fit hits.